The ncr-writeup skill in Anthropic's Claude for Manufacturing plugin handles nonconformance reports (NCRs) and rests on one rule: "Nonconformance is always against a specific requirement, never just 'it looked wrong.'" Under that rule, a report with no cited requirement does not count as an NCR at all. Another skill in the same plugin, `root-cause-capa`, enforces the rule downstream. It blocks when it receives such a record and points back to ncr-writeup's reference file on citing requirements, `requirement-citation.md`.